**It bugs me that the reviewer looks at screenshots the builder produced. I believe the evaluator in cwc-long-running-agents can be given a browser to check for itself. True?**

True. The anthropics/cwc-long-running-agents README calls this the "Browser-verified evaluator" pattern: the evaluator subagent opens the running app itself instead of trusting the builder's screenshots. To set it up, add `@playwright/mcp` or Claude in Chrome to `tools:` in `agents/evaluator.md`, the file that defines the subagent. It is listed as a next-layer pattern that you add, beyond the basic evaluator, which reviews the diff and screenshots. For Playwright MCP usage, the README points to the frontend design discussion in Anthropic's article Harness Design for Long-Running Application Development.